`debug` and `debugFile` are options for programmatic control of debug logging, added to the Claude Agent SDK for TypeScript in version 0.2.30. That release also covered PDF reading. It added `pages`, an optional field on `FileReadToolInput` for reading specific PDF page ranges, and `parts`, an output type on `FileReadToolOutput` for page-extracted PDF results.